**Q: I've shipped on the Zoom Video SDK before, but not on Windows. My understanding is that screen share subscription goes in `onUserShareStatusChanged`. Right? And what about mute state, chat and failed video subscriptions?**

Right: in the Windows SDK's `IZoomVideoSDKDelegate`, `onUserShareStatusChanged` is where you subscribe to screen share, using the `shareAction` parameter it receives. Mute and unmute are tracked in `onUserAudioStatusChanged`. Chat messages are handled in `onChatNewMessageNotify`, which is called when a new message is received. When a video subscription fails, handle it in `onVideoCanvasSubscribeFail`.

```cpp
void onUserShareStatusChanged(IZoomVideoSDKShareHelper* helper,
                              IZoomVideoSDKUser* user,
                              IZoomVideoSDKShareAction* shareAction) override {
    // use shareAction to subscribe
}

void onVideoCanvasSubscribeFail(ZoomVideoSDKSubscribeFailReason reason,
                                IZoomVideoSDKUser* user, void* handle) override {
    // handle subscription failure
}
```